# A Zoom Meeting Followed Through `MeetingServiceEventListener`

The partner-built Zoom plugin for Claude, kept in Anthropic's knowledge-work-plugins repository, offers a C++ `MeetingServiceEventListener` template for Zoom Meeting SDK apps on Windows. An application gives its constructor three function pointers, `onJoined`, `onEnded` and `onInMeeting`, and the method `onMeetingStatusChanged(MeetingStatus status, int iResult)` decides when each one runs. The eight handled statuses appear below in the order that the template lists them.

1. `MEETING_STATUS_IDLE` is logged.
2. `MEETING_STATUS_CONNECTING` is logged, and `onMeetingJoined` fires.
3. `MEETING_STATUS_WAITINGFORHOST` is logged.
4. `MEETING_STATUS_INMEETING` is logged, and `onInMeetingCallback` fires.
5. `MEETING_STATUS_DISCONNECTING` is logged.
6. `MEETING_STATUS_RECONNECTING` is logged.
7. `MEETING_STATUS_FAILED` is logged as an error with the `iResult` code, and `onMeetingEnded` fires.
8. `MEETING_STATUS_ENDED` is logged, and `onMeetingEnded` fires.

A status outside these eight is printed as unknown. Despite its name, the "joined" callback runs at the connecting stage, not at the in-meeting stage:

```cpp
case MEETING_STATUS_CONNECTING:
    std::cout << "Meeting status: CONNECTING" << std::endl;
    if (onMeetingJoined) onMeetingJoined();
    break;
```

Four further methods cover events that are separate from status changes. `onMeetingStatisticsWarningNotification(StatisticsWarningType type)` prints the warning type. `onMeetingParameterNotification(const MeetingParameter* param)` prints a line only after confirming that `param` is not null. `onSuspendParticipantsActivities()` prints "Participants activities suspended", and `onAICompanionActiveChangeNotice(bool isActive)` reports AI Companion as activated when `isActive` is true and deactivated when it is false.